Purchase orders at a restaurant group can be approved from a manager's phone or from the back-office desktop. The ordering agent runs on Claude Managed Agents (beta), and the developer planned a shared lock so that her Python worker would know which device had answered.

Anthropic's reference custom tool loop for Python already settles who decides. For any call, the first processed `user.tool_confirmation` event (the message that allows or denies a paused call) counts as the decision, regardless of its sender. A different client can therefore approve, and so can an earlier run of the same worker process. An allow also ends an approval prompt that is still open, so the desktop prompt run by the loop stops waiting once the phone's allow is processed.

A confirmation without `processed_at` is only queued. The server can still drop it, so the loop ignores it.